To retire an MCP tunnel permanently from an existing Claude Admin API integration, send a POST request whose path contains the tunnel's ID and ends in `/archive`. The full path is `/v1/organizations/tunnels/{tunnel_id}/archive`, and the ID string fills the `tunnel_id` slot. Check the ID before sending, because archival is irreversible. This operation is named Archive Tunnel. It is in beta and it is deprecated, with removal planned after a migration window, so new integrations should use `/v1/tunnels` on the Claude API.